Verifying one event in the beta Access Transparency log takes an audit path and a signed checkpoint to test it against. The Compliance API's inclusion endpoint returns both. The path arrives in `hashes` as base64 sibling hashes, leaf level first and moving toward the root. The most recent signed checkpoint arrives as a string in `checkpoint`, and the tree size is read from it. The requested position comes back in `leaf_index`. In every such response, `type` holds the value `transparency_log_inclusion_proof`.